**Q: So it turns out our project uses the Google managed flavor of Claude on Google Cloud. I'd been reading Anthropic's Claude API retention policy all morning. Wrong document?**

For your platform, yes. On Claude Models on Google Cloud (Google managed), the cloud provider is the data processor, so the retention and compliance controls equivalent to Anthropic's zero data retention (ZDR) and HIPAA readiness are set out in that platform's own policies.

What you read does describe the similarly named Claude Models on Google Cloud (Anthropic managed). There Anthropic is the data processor, the retention policy matches the first-party Claude API, ZDR is available on request, and HIPAA readiness is available with platform-specific requirements.